The MCP connector interacts with preserved thinking differently by model when a server's tool list changes between requests. For thinking blocks from Claude Fable 5.2, the changed list counts as an edit. For blocks from Claude Fable 5.1 or Claude Opus 5.5, it does not. On any model with preserved thinking, developers should test the integration, or pin the MCP server's tool list where pinning is supported.